400 Bad Request is the answer to a bad page cursor on the Claude Compliance API local session messages endpoint, which gives Claude Enterprise organizations transcripts of sessions from users' machines. A cursor is invalid when it was issued for another session or another `order`. It is expired once 24 hours have passed since the first page of its pagination walk. For an expired cursor, begin again without the `page` parameter, and expect the new walk to reflect the current retention boundary.